An engineering manager at a logistics firm is asked how much work it would be to wrap Zoom's call center API in an internal client library. She needs a sense of the API's size before assigning people to it.

The Zoom plugin, a partner-built Claude plugin in Anthropic's knowledge-work-plugins GitHub repository, gives the counts in the coverage table of its Zoom Contact Center API inventory: 278 endpoint operations, 157 path templates and 25 tags.

Operations outnumber paths because one path template can accept several HTTP methods. The template `/contact_center/system_statuses/{statusId}`, for example, carries three operations: GET, PATCH and DELETE. A tag is a named group of operations, such as Address Books or Agent Statuses. For full coverage she would plan for 278 operations, and the 25 tags give her a ready way to divide them among the team.